**Q: Auditing our use of the Claude SDK Tool Runner. By which paths could a tool fire on a bad or truncated call?**

The risk is a streamed final message ending with a `tool_use` block whose input is incomplete, as can accompany `schema_enforcement_failed` on Claude Opus 5.6 and Claude Sonnet 5.6. Check these paths in the Tool Runner (beta):

- Older SDK tool runners can run that call, so update the SDK.
- In current releases too, `generate_tool_call_response()` / `generateToolResponse()` runs it.
- Adding the turn with `pushMessages()` or `setMessagesParams()` also runs it in current releases.
- With `run_tools_eagerly` / `runToolsEagerly`, a complete call can run before the stop reason is known.

The safe rule is to run tools only when `stop_reason` is `tool_use`, and on a stream only after `message_stop`.